Someone changed the camera settings at a bakery's quality-check station, and for a week the boxes around burnt loaves were misplaced. The larger photos had exceeded the model's image limits, and the Claude API had downscaled them silently, as it ordinarily does. The developer wants such requests to fail loudly.

One field on the image block does this:

```json
"transformations": {"oversized_image": "error"}
```

With it set, an image that would be resized gets a 400 response naming the size that fits. The station can log the failure, shrink the photo to that size and resend it, after which Claude's coordinates match the image sent.

What counts as oversized depends on the model: more than 2576 px on the long edge or 4784 visual tokens for Claude 4.7 and later, and more than 1568 of either for all other Claude models.